**Q: I'm new to managing keys for an organization through the Claude API. What operations on API keys are available?**

The Claude API's beta organization API has an API keys resource with six endpoints, all under `/v1/organizations/api_keys`:

| Endpoint | Method and path |
|---|---|
| List API Keys | `GET /v1/organizations/api_keys` |
| Retrieve API Key | `GET /v1/organizations/api_keys/{api_key_id}` |
| Update API Key | `POST /v1/organizations/api_keys/{api_key_id}` |
| Enable API Key | `POST /v1/organizations/api_keys/{api_key_id}/enable` |
| Disable API Key | `POST /v1/organizations/api_keys/{api_key_id}/disable` |
| Revoke API Key | `POST /v1/organizations/api_keys/{api_key_id}/revoke` |

List and Retrieve use GET, and the other four use POST. Five of the six act on one key, identified by `{api_key_id}` in the path. To view or create your own API keys, go to the API keys page in the Claude Console.